Reading the logs of a sales-forecasting tool, Viktor notices that one question to Claude produced several separate scripts, each followed by output. He suspects that his code is sending duplicate requests to the Anthropic API.

His request included the code execution tool, which lets Claude run Python in an isolated Docker container, and what he sees is how that tool works. Claude can execute code multiple times during a single conversation, and even during a single response, building up its analysis iteratively. Each execution cycle includes the code and its results. Those results are captured and interpreted by Claude for the final response. Viktor's parser should therefore expect more than one pair of code and output in a response, rather than treating the extra cycles as an error.